**How to stage a change to a Gusto payroll with the small-business plugin**

These steps follow the connector notes in Anthropic's small-business plugin (`shared/connector-call-shapes.md`), which tell Claude how to call Gusto's payroll tools.

1. **Find the run.** A bare `list_payrolls` call covers pay periods that ended in the past six months up to today, so a current period that has not ended yet is missing. Pass `processing_statuses: unprocessed` with an `end_date` up to three months ahead, then take the item whose `check_date` is nearest.

2. **Read it.** Call `get_payroll` before `update_payroll`, always.

3. **Populate the roster if it is empty.** A payroll with `employee_compensations` empty and `calculated_at` null has no materialized roster. Make one `update_payroll` call with an empty `employee_compensations` array to fill it, and make the real call afterwards.

4. **Choose the right line.** Hourly lines can be edited only for nonexempt FLSA statuses. An adjustment for a salaried person goes in `fixed_compensations` under an existing name.

5. **Compute the total.** Values replace what is there. Sending `hours: "45"` sets the line to 45; it does not add 45. Work out the new total from the current value and show the change, such as "40 → 45", before calling.

6. **Send only what changes.** The update is partial, so omitted employees and omitted lines are left alone.

7. **Stop there.** `update_payroll` cannot submit a payroll. Submission is the job of `run_payroll`, a tool that the small-business plugin never calls.